**Fields of a `tool_search_tool_result` block**

`tool_search_tool_result` reports what the Claude API's tool search (Claude 4.5 and later models) found. Its `tool_use_id` repeats the `srvtoolu_...` ID of the search call. Its `content` is an object of type `tool_search_tool_search_result`, which holds the `tool_references` array. Each item there is a `tool_reference` with a `tool_name`. Leave the block unmodified in the message history.

```json
{
  "type": "tool_search_tool_result",
  "tool_use_id": "srvtoolu_01ABC123",
  "content": {
    "type": "tool_search_tool_search_result",
    "tool_references": [{ "type": "tool_reference", "tool_name": "get_weather" }]
  }
}
```